`usage.iterations` is an array in Claude Messages API responses that reports tokens for each sampling iteration. It matters for threshold compaction (beta header `compact-2026-01-12`), which summarizes older context at a token trigger and needs an extra sampling step to do so. That step counts toward rate limits and billing. In a request that compacts, the array lists a `compaction` iteration and then the main `message` iteration, each with separate `input_tokens` and `output_tokens`.